An interface designer is sketching the lobby screen for a virtual museum tour made in Unity. Visitors will pass through it before they enter a shared video room with a guide, and he needs to know what information the app must have ready at that point.

According to the Unity Lifecycle Workflow in the Zoom plugin's Video SDK skill, part of the partner-built section of the anthropics/knowledge-work-plugins repository, the join step uses two things. Its wording is "Join session with topic/session name and display identity." The topic or session name identifies the session being joined, and the display identity is how the participant is presented in it.

This is step 3 of the operational sequence. It comes after the app has requested a token from the backend and has initialized the SDK wrapper and event handlers. The designer therefore plans for both values to be settled by the time a visitor taps the entry button.